When a user asks Claude about a Stripe balance, payouts, fees, refunds, charges, revenue or invoices, the Windsor.ai for Finance plugin has a skill for that service. Analysis of payments and subscriptions runs through Windsor.ai, and the same skill can create new customers and subscriptions. Its name in the plugin is `stripe`.